Rate limiting under SEP-1686, the Model Context Protocol Tasks proposal created 2025-10-20, is recommended (SHOULD) for receivers, the side that runs tasks, on four kinds of activity. Task creation is limited to prevent resource exhaustion. Task status polling and task listing requests are each limited to prevent denial of service. Attempts to retrieve task results are the fourth target. SEP-1686 is kept as a historical record of the experimental tasks feature in the `2025-11-25` specification.